**Finding one cause behind many wrong answers**

Several failed test cases often trace back to a single gap, and a cluster reveals it. If most errors hit the same type of input and the same output field, a shared cause is likely, for example an instruction missing from the prompt. Seeing the cluster takes two labels per failure: what kind of input it was, and which field was wrong. Sorting failed cases along these two lines is how Claude Academy's Introduction to Evals course starts diagnosing a low eval score.